**The code-migration skill: purpose, scope and opening move**

Anthropic's GitHub repository anthropics/code-migration-kit-with-claude-code, the Claude Code Migration Kit, includes a skill named `code-migration` in `skill/SKILL.md`. It directs Claude through a large-scale language migration in six steps: create the map and the rules, stress-test the rules, translate everything, compile, run it, and match behavior.

The skill applies when a user wants to migrate, port or rewrite a codebase from one language to another. Its description offers sample requests such as "migrate this to Rust", "port our Python CLI to TypeScript" and "should we rewrite this in Go?". A request for a migration feasibility assessment also qualifies. Two jobs are excluded: single-file conversions, and incremental JS→TS adoption, which in the skill's words "needs no machinery".

Two documents come before any action. The kit's `README.md` defines the process and its `CLAUDE.md` defines the standing rules, and Claude is told to read both. The skill locates them through a `[kit path]` placeholder that gets set at installation. Four standing rules take priority over convenience: queues live on disk, sign-off gates end workflows, the rulebook is read-only inside loops, and reviewers are adversarial and separate.

The gate rule shows up in the very first phase. If the `migration/` directory is absent, no migration artifacts exist yet, so the instruction is to run `prompts/00-feasibility.md`, produce the report, deliver the verdict and stop. Step 1 must not begin in that session, even when the verdict is "migrate now", because the human kicks off each phase.